A boolean called `is_file_update` appears in one of the four possible outcomes of text editor code execution in the Claude API beta Messages API. That outcome is the create result, identified by the type `text_editor_code_execution_create_result`. The remaining three outcomes are a view result, a str_replace result and an error object. Whichever one comes back, it sits in the `content` field of a response block whose type is `text_editor_code_execution_tool_result`.